During an incident, working out which AI agent accessed a resource, triggered an error or made a specific decision becomes guesswork if agents cannot be told apart in the logs. Splitting work across several agents that all share one set of credentials also leaves risk uncompartmentalized. Anthropic's answer to both problems, in its "Zero Trust for AI Agents" guide, is separate access credentials for each agent plus a persistent, unique, cryptographically rooted identifier for every agent instance, which supports log filtering, reconstruction of actions and attribution.